# Glossary: terms that come up when a cloud account won't link

These entries define vocabulary from Anthropic's Verification Portal for Claude Platform.

**Verification Portal.** The place where an admin links a cloud account, meaning an AWS account, a Google Cloud project or an Azure subscription. Two limits apply: an account can be linked in only one place at a time, and an organization has a maximum number of accounts that it can link on each cloud.

**Resource control policy (AWS).** A policy that can stop principals outside your AWS organization from assuming roles. Such a policy can keep an AWS account from verifying. When the portal shows "Couldn't verify access" during linking and none of the causes it lists under the message fits, ask your AWS admins whether one is in force.

**Domain-restricted sharing policy (Google Cloud).** A policy under which IAM grants can go only to members of your organization. It explains why a Google Cloud command run to link a project can fail with "do not belong to a permitted customer". The same problem can be worded "not in permitted organization".

**In progress.** A status on the **Linked accounts** page. The link is in place, and Anthropic hasn't finished sharing your existing user profiles with the account. Waiting is the only step.

**Taking longer than expected.** The status for profile sharing that has stalled. The account itself remains linked. Your account team or Anthropic support should hear about it if the status doesn't change.